**The mount path is computed from the store name**

The mount path of a memory store is the directory where a self-hosted Claude Managed Agents session finds that store's files. It isn't a settable field. The path sits under `/mnt/memory/` and comes from the store's name, so "User Preferences" becomes `/mnt/memory/user-preferences/`. Cloud sessions use the identical path, and the session's system prompt describes it to the agent. On self-hosted environments the download to that location is done by `EnvironmentWorker` in the Python, TypeScript or Go SDK; the `ant` CLI worker doesn't mount stores.